**"Skill not found" on a scheduled run, though it works locally**

A skill runs fine in Claude Code on your machine, yet a scheduled run reports that it was not found. Check where the skill is stored. If its only copy is in `~/.claude/skills/`, a run in the cloud has no access to it, because every such run begins as a fresh cloud session that doesn't read your machine's personal skills folder. This is the expected behavior of a cloud scheduled task; Desktop scheduled tasks run locally and do load that folder.